A newsroom's tooling team is describing its headline assistant's deployment identity in Terraform. Months ago, a colleague already registered GitHub Actions as a trusted token source for the organization by hand, and the team wonders whether to add a second registration.

That registration is a federation issuer, and an organization that already has one for GitHub Actions shouldn't create another. With the Anthropic Terraform provider on the Claude API, the team imports the existing issuer and sets `name` to the name it has now. If the colleague called it `github-actions`, the block reads:

```hcl
resource "anthropic_federation_issuer" "github" {
  name       = "github-actions"
  issuer_url = "https://token.actions.githubusercontent.com"
}
```

One restriction can apply after the import. If the issuer backs a federation rule with the `org:admin` scope, any later change to the issuer has to be made in the Claude Console.